Plaintext and redacted are the two delivery forms a developer can meet when a Claude Managed Agents session consults another model in the middle of a turn. Such consultations use threads known as consultation threads. Both the threads and the two kinds of delivery belong to the advisor feature, which is configured through the `advisor` key inside `multiagent`.